**Q: Fully automated pipeline on Claude Fable 5.1, turns run back to back. Any downside to picking the 1-hour prompt cache just to be safe?**

Yes, you would pay more. In Anthropic's 20-issue triage tests with no pauses between turns, the 1-hour cache was the most expensive of three settings.

On Claude Fable 5.1 a session averaged $3.09 USD with the 1-hour cache, $2.42 USD with the 5-minute cache, and $2.29 USD with keep-alive, which is the 5-minute cache refreshed by a `max_tokens: 0` request on the same prefix every 4 minutes.

Claude Fable 5.2 also had the 1-hour cache at the top, at $2.66 USD, compared with $2.18 USD for the 5-minute cache and $2.23 USD for keep-alive.